**`allowManagedHooksOnly` and worktree hooks**

Set to `true` in Claude Code's managed settings, `allowManagedHooksOnly` keeps Claude Desktop on 3P from running the worktree hooks of a repository or of a user's plugin outside a corporate launcher's macOS sandbox.

```json
{ "allowManagedHooksOnly": true }
```

It matters because a command that Claude runs can add a worktree hook to the repository's Claude Code settings, and Claude Desktop itself executes such hooks, beyond both the launcher and its sandbox. The setting also stops things other than worktree hooks, so review its full effect on user hooks before deploying it.